**How the sample `AuthSystem` reports failure**

The test-driven development example in Anthropic's guide "Scaling agentic coding across your organization" presents a file, `auth_system.py`, as Claude Code's response to an implementation request. Besides a `User` class, the file defines two exceptions, `AuthenticationError` for failed authentication and `ValidationError` for failed input validation. The `AuthSystem` class offers `register`, `login`, `generate_access_token`, `generate_refresh_token`, `verify_token`, `request_password_reset` and `reset_password`, and these methods handle a bad input in different ways.

`login` raises. An email that is not in the database and a password that does not match both produce the identical `AuthenticationError("Invalid credentials")`, so the error text is the same in either case. A successful call returns an access token, a refresh token and the user's id and email.

`request_password_reset` neither raises nor reports failure when it is given an unknown address:

```python
if not user:
    # Don't reveal if email exists or not
    return {'success': True, 'message': 'Reset instructions sent if email exists'}
```

The comment states the motive, which is to avoid revealing whether the email exists.

`verify_token`, which checks a JSON Web Token (JWT), converts library exceptions into return values. It calls `jwt.decode(token, self.secret_key, algorithms=['HS256'])` inside a `try` block and handles two cases:

```python
except jwt.ExpiredSignatureError:
    return {'valid': False, 'error': 'Token expired'}
except jwt.InvalidTokenError:
    return {'valid': False, 'error': 'Invalid token'}
```

A caller of `verify_token` inspects the `valid` key of the dictionary, whereas a caller of `login` has to catch an exception.